**When Claude Desktop supplies no `deniedMcpServers` list**

A Code session in Claude Desktop on 3P receives part of its policy as Claude Code managed settings, and that policy can include a `deniedMcpServers` list of denied MCP servers. There are two cases in which the app omits this list, and both depend on the `deniedPluginMcpServers` configuration key: the administrator has left the key unset, or has given it a list with no entries.